**Decision guide: does the Anthropic and Asana agents webinar cover your question?**

The on-demand webinar "How Anthropic and Asana transform work at scale with AI agents," listed on claude.com, deals with transforming work through Claude-powered AI agents at scale. The questions below match common starting points to the topics that it covers.

**Are you unsure where to begin with AI agents?** The webinar offers guidance on where to start, and it describes how agents address core enterprise use cases.

**Is your team weighing new AI features against its main use case?** One of the webinar's topics is "Core value over feature chasing." Its argument is that a focus on core use case value wins out over building "AI for AI's sake."

**Do you need to choose a design for an agent system?** The topic "Agent architecture in practice" presents design patterns that work, with orchestrator-worker models named as one example. It also addresses when each approach should be used.

**Will the agents be deployed across a global organization?** Under "Enterprise deployment realities," the webinar takes up three matters:

- infrastructure resilience
- compliance pathways
- scaling considerations for global organizations

A yes to any of these four questions means that the webinar lists the subject among the things it covers.